"Lines of code accepted" is a usage metric in the Claude Code analytics dashboard. It totals the lines of code that Claude Code's Edit and Write tools added or removed in accepted edits. Rejected suggestions are excluded, and lines deleted later don't reduce the total. The metric has this definition on both the Team and Enterprise dashboard and the Claude Console dashboard for API customers.